One question to an orchard irrigation agent, "Which rows need water tonight?", takes three requests to the Claude API: Claude reasons and calls a soil sensor tool, reasons again and calls a weather tool, then answers. The developer's usage report needs a column for each piece of reasoning.

All three requests belong to a single turn in progress, and thinking is accounted for by the request that produced it. In the third request, the new thinking is billed as output and counts toward `max_tokens`. The thinking from the first two requests, sent back with the history, is billed as input and doesn't count toward `max_tokens`. Both kinds take up space in the context window. So the output limit has to cover only the current request's generation, while the window has to hold the reasoning from all three.